**Q: We never set up an export when we rolled out Claude Code, and now someone wants a year-in-review. Have we lost the early months?**

Retention shouldn't be the obstacle. Historical Claude Code analytics data is retained and stays accessible through the Claude Code Analytics API, and there is no specified deletion period for it. To rebuild the history, request past dates one at a time, because `starting_at` returns metrics for a single day only:

```
https://api.anthropic.com/v1/organizations/usage_report/claude_code?starting_at=2025-09-08&limit=1000
```

For each date, keep passing `next_page` as the `page` parameter until `has_more` is `false`. The history covers usage authenticated against your Claude Console organization, so sign-ins through Claude subscription plans won't be in it.